**Is anything still required before an invoiced app is published?**

Yes, one setup task still comes first. A developer who hears that domain proof, the homepage and the redirect URI rule are all waived might assume a Linked billing app (Claude Platform OAuth beta) is ready to publish as it stands. Those waivers do apply to organizations that Anthropic invoices for API usage and that buy no prepaid credits, the arrangement called invoiced billing. What they leave in place is client authentication, which has to be set up first.